**Code review: null values in organization setting changes**

The Python helper under review reads entries from the `updates` array of a `ClaudeOrganizationSettingsUpdated` activity, returned by the Claude Compliance API at `GET /v1/compliance/activities`. It reports whether a setting was on before a change.

```python
def was_on(entry):
    return bool(entry.get("previous_value"))
```

The reviewer flagged `bool(...)`, which turns null into `False` for every setting. The field holds an optional boolean or null, and null means something different from one setting to the next.

For `email_updates_from_anthropic_enabled`, the "Email updates from Anthropic" setting, a null `previous_value` means it had not been set, so the default (on) applied. The helper reports that case backwards.

For `claude_security_overlapping_projects_enabled`, the Claude Security setting on whether more than one project may cover the same code, null in `previous_value` or `current_value` means unset, and the default is off. For `artifact_parent_organization_invites_enabled`, which allows email invitations to an artifact for people in other organizations under the same parent organization, a null `previous_value` also means unset and off. The helper is right in these two cases only by coincidence.

For `claude_security_create_projects_enabled`, which controls whether members may create Claude Security projects, null in either field means the setting is or was not set, so its default applies. The reviewer asked that the helper leave this case unresolved.

The revised version states each rule explicitly:

```python
UNSET_PREVIOUS = {
    "email_updates_from_anthropic_enabled": True,
    "claude_security_overlapping_projects_enabled": False,
    "artifact_parent_organization_invites_enabled": False,
}

def was_on(entry):
    value = entry.get("previous_value")
    if value is not None:
        return value
    return UNSET_PREVIOUS.get(entry.get("type"))
```

A null for any type outside the table now returns `None` instead of a guess.